On a Tuesday afternoon, a retailer's inventory assistant stops responding in the middle of conversations, and new conversations won't start either. Nobody has deployed code. The assistant runs on Claude Managed Agents with this `model` setting, which pins the geography serving its model requests:

```json
{"id": "claude-opus-5-6", "inference_geo": "global"}
```

Earlier that day, an administrator removed `"global"` from the workspace's `allowed_inference_geos` allowlist. That edit explains both symptoms. Once the allowlist narrows so that an agent's pin is no longer allowed, new sessions can't be created from the agent, and running sessions refuse further turns. Pins are never grandfathered, because workspaces rely on them for compliance.

To serve users again, the developer can update the agent's pin to a value that the allowlist still permits and start new sessions from the updated agent. The stalled sessions can't be switched over, because a pin is fixed for a session's lifetime.